Halfway through chasing a flaky test, Bashir realizes that the stronger model he set up has not chimed in once. Nothing failed and no error showed. He picks another model, and still nothing happens.

One cause fits both symptoms. Claude Code's advisor tool (deprecated) lets Claude consult a second model, and the API validates the pairing even after Claude Code has attached the advisor. If the API refuses it, Claude Code resends that request without the advisor. The conversation carries on with no error and no advisor calls.

A different advisor picked with `/advisor` at that point takes effect after `/clear` or `/compact`, and in new sessions. To apply it without starting a new session, he runs these in order:

```
/advisor opus
/compact
```

Once the advisor is active and Claude calls it, the transcript shows an `Advising` line with the advisor model's name.